**One call to both grant a higher cap and close the member's request? Claude Enterprise, Python.**

Yes: `POST /v1/organizations/spend_limit_increase_requests/{id}/approve` in the Spend Limits API. It resolves the member's increase request and writes the per-user override (the cap specific to that member) together. Choose it over `POST /v1/organizations/spend_limits` whenever a request is pending, because that endpoint leaves the request open. In the Python SDK's `beta` namespace:

```python
import anthropic

client = anthropic.Anthropic()

approved = client.beta.organization.spend_limits.increase_requests.approve(
    "slir_01AbCdEfGhIjKlMnOpQrSt", amount="75000", suppress_notification=True
)

print(approved.id, approved.status)
```

`amount` is the new cap as a decimal string in minor units, such as cents. Pass `suppress_notification=True` when your own system tells the requester. The call requires an Enterprise Admin API key with `write:spend_limits`.